**Setting `served_version_id` to the value it already has looks like a no-op. Can I optimize that call away?**

No, keep it. In the Claude Enterprise Plugins API, every successful `POST /v1/organizations/plugins/{plugin_id}` that sets the served version does two things even when the ID is unchanged: it sets the pin through the API again, and it cancels any wait. The pin is what keeps members on one version while new uploads are stored without being served.

A release pipeline therefore sends the request on every run, including runs that promote nothing, using the version ID it saved earlier. The pin also has a limit. It always holds back your own uploads, but it does not always hold back a version that an administrator saves in claude.ai.